The `/** @var MyModel[] */` docblock is one of two ways to declare an array's element class for structured outputs in the Claude PHP SDK; the attribute `#[Constrained(itemClass: MyModel::class)]` is the other. Either one makes the SDK add an `items` schema, which describes each element, to the `array` property. The condition is that the element class is a nested `StructuredOutputModel`. Scalar element types get no `items`.

```php
use Anthropic\Lib\Concerns\StructuredOutputModelTrait;
use Anthropic\Lib\Contracts\StructuredOutputModel;

class Chapter implements StructuredOutputModel
{
    use StructuredOutputModelTrait;
    public string $heading;
}

class Outline implements StructuredOutputModel
{
    use StructuredOutputModelTrait;

    /** @var Chapter[] */
    public array $chapters;
}
```